Corrections from several reviewers pile up over a week, and the paralegal who keeps the team's guidelines current worries that they will be forgotten. She also does not want the guidelines changing without a person agreeing first.

Molly Villagra, a product counsel at Anthropic, built a weekly routine for a similar job in the marketing legal review Slack channel. She instructed Claude Tag, which brings Claude into chat tools like Slack, to review the week's counsel feedback each Friday and propose an update to the channel's shared instructions for her approval. Claude Tag drafts the change, and approving it is Villagra's part.

The idea grew out of an earlier feedback loop, when Claude Tag added a new verification instruction at her request. Anthropic described the Friday routine in its August 28, 2026 post "How Anthropic employees use Claude Tag."